**What different project records teach a skill**

Recurring concerns and reviewer expectations are recorded in code review comments and issue trackers. Patterns become visible in version control history, particularly in patches and fixes, since these show what actually changed. Real-world failures paired with their resolutions are useful too, as are API specifications, schemas, configuration files, style guides, runbooks and internal documentation. All of these make good input when an LLM is asked to synthesize an Agent Skill from a project's existing artifacts.